A wedding venue finder checks availability, catering menus and parking for each location a couple shortlists. The developer wants those checks requested together and needs to know how hard to push in the system prompt.

For Claude 4 and later models on the Claude API, there are two strengths of system prompt for parallel tool use, which means several tool calls in one response. The basic version is a single sentence:

```text
For maximum efficiency, whenever you need to perform multiple independent operations, invoke all relevant tools simultaneously rather than sequentially.
```

The stronger version is a tagged block, recommended if the default isn't sufficient:

```text
<use_parallel_tool_calls>
For maximum efficiency, whenever you perform multiple independent operations, invoke all relevant tools simultaneously rather than sequentially. Prioritize calling tools in parallel whenever possible. For example, when reading 3 files, run 3 tool calls in parallel to read all 3 files into context at the same time. When running multiple read-only commands like `ls` or `list_dir`, always run all of the commands in parallel. Err on the side of maximizing parallel tool calls rather than running too many tools sequentially.
</use_parallel_tool_calls>
```